A knitting-pattern helper lets hobbyists ask follow-up questions about a sweater over many messages, and its developer wants the repeated history billed more cheaply without editing any message objects. Automatic prompt caching on the Claude API needs one field, placed at the top level of the request body and not inside a content block:

```json
{
  "cache_control": {"type": "ephemeral"},
  "system": [{"type": "text", "text": "<pattern instructions>"}],
  "messages": [...]
}
```

The system then picks the breakpoint, the point up to which the prompt is cached. The entry's lifetime (TTL) defaults to 5 minutes. For knitters who answer after finishing a row, adding `"ttl": "1h"` to the same field gives a 1-hour TTL at a 2× write price. The automatic breakpoint takes one of the request's 4 breakpoint slots, leaving three for explicit markers. Models or platforms without automatic caching reject the field.